Adding new records to QuickBooks Online or Xero books from Claude is handled by a family of tools named for the record type. For transactions and documents there are `create_invoice`, `create_estimate`, `create_credit_memo`, `create_payment`, `create_deposit`, `create_bill`, `create_bill_payment`, `create_purchase` and `create_journal_entry`. For people there are `create_customer` and `create_employee`, while `create_account`, `create_class`, `create_department` and `create_item` cover other ledger records. All fifteen are among the tools that the Claude marketplace lists for NumbersGame MCP.